A genealogy assistant works through family records over hundreds of turns, and its developer has copied a cookbook routine that drops the oldest messages before each Claude API request. The routine runs in the app's own code, which makes it client-side pruning: editing the conversation history before sending it in order to pay for fewer input tokens.

The edit needs checking before it ships. Anthropic's Preserved thinking page governs which history edits are valid, and the client-side prune recipes in both the cost guide and the cookbook do not account for preserved thinking. Appearing in either place therefore does not show that a recipe is valid. The developer lists exactly what the routine removes or rewrites, compares each edit with the rules on the Preserved thinking page, and follows that page wherever it conflicts with the recipe.